**Approval prompts that appear in the terminal but not in the desktop app**

Operations manager Fatima had her organization require approval for a tool that edits customer tickets. Terminal users of Claude Code get prompted on every call. A colleague running a local session in the Claude desktop app doesn't.

The tool belongs to a claude.ai connector (an MCP server connected through claude.ai), and the requirement is the organization's `ask` control. In the desktop app's local and SSH sessions, `ask` never reaches Claude Code. Claude Code handles the tool under the session's ordinary permission rules instead of prompting on every call.

The other control, `blocked`, does take effect in these sessions, because the desktop app withholds blocked tools before it delivers a connector. If Fatima needs the tool kept out of desktop sessions, `blocked` achieves that, though claude.ai chat applies the same setting and loses the tool as well.